**New to this. The model wrapped up with a progress report once its budget was used, and there's more work left. Do I have to start a whole new conversation?**

You can stay in the same one. In the Claude API's task budgets beta (header `task-budgets-2026-03-13`), once a model such as `claude-sonnet-5-6` has ended its turn, whether because the budget ran out or for another reason, send a follow-up without tool results:

```json
{ "role": "user", "content": "Continue." }
```

That message begins a new turn, and the new turn gets a fresh budget. Expect less room than the full figure suggests, though. Today the countdown of remaining tokens still counts the earlier turns' history while that history remains in the context.